**Matching a feature to its Zoom Video SDK Windows sample**

A complete GUI application built on the Zoom Video SDK for Windows can be studied in VSDK_DuilibDemo2. Real-time captions from live transcription are demonstrated in VSDK_TranscriptionAndTranslation. Monitoring quality through network statistics is the job of VSDK_ServiceQuality, and starting or stopping a cloud recording is covered by VSDK_CloudRecording. For RTMS integration, the sample is VSDK_RTMSDemo. These pairings come from the overview table of official Zoom samples in the Zoom plugin's Video SDK Windows skill for Claude.